Sana uses Claude Code to publish a volunteer-roster artifact to claude.ai, with its entries kept in the artifact's database. Two things bothered her: dropping one outdated field meant rewriting a whole document, and her unreliable Wi-Fi sometimes cut out during a publish. Claude Code 2.1.273, released September 15, 2026, improved both. An artifact database update could now remove a single field without rewriting the whole document. And a publish whose connection dropped after it had reached claude.ai was re-sent safely, where before it could fail or create a duplicate version. On 2.1.273, Sana could ask Claude to remove just the outdated field from an entry.